**`releaseChannel` changes that can't be rolled back**

Changing `releaseChannel` from `staggered` (the slower channel) to `stable` updates a Claude Desktop device to a newer release, and switching back to `staggered` does not restore the older one. Since `stable` is the default, the same thing happens if the key is removed or is set only in a place the device doesn't read. A device on `staggered` whose version is ahead of the current `staggered` release then receives no updates until `staggered` passes that version.